When teammates on one repository should all get the same Claude Code hook, an automatic action tied to a lifecycle event, define it in `.claude/settings.json` and commit that file. For a hook that belongs to one project but should stay out of what you share, use `.claude/settings.local.json`, which becomes gitignored when Claude Code saves a setting there. A personal hook meant for every project on your machine goes in `~/.claude/settings.json`, a file that is local to that machine and not shareable.